**Q: I assumed the remote side freezes the moment Claude Desktop loses its SSH connection and does nothing until I'm back. Is that right?**

It isn't. When Claude Desktop disconnects from an SSH remote session, the Claude Code engine on the host carries on with the current turn, meaning Claude's work until it finishes responding. It either finishes that turn or stops at a permission prompt, and then it idles.

Idle doesn't mean inert, either. An idle engine can start a new turn by itself with nobody connected, for example when a `/loop` task comes due or when a background command ends. So you may come back to find that Claude did more than finish the turn you left running.